Lukas, a product manager, is setting up a new initiative from scratch and wants to know exactly what he could build through Claude in his team's Astravue workspace.

The Astravue App for Claude names its tools with the prefix `astravue_`, and its creation tools include:

```
astravue_create_space
astravue_create_project
astravue_create_task
astravue_create_subtask
astravue_create_personal_task
astravue_create_checklist_item
astravue_create_tag
astravue_create_task_status
astravue_create_filter
astravue_create_custom_field
astravue_create_custom_field_option
```

For Lukas, that list covers the structure of the initiative: a space and a project to hold it, tasks with subtasks and checklist items, and a personal task for his own follow-up. It also covers the ways of organizing that work, through tags, task statuses, filters, custom fields and the options for those fields.